**Four skills compared: script, captions, variants and review in UGC Video Ads Skills - Automations.app**

The Claude marketplace plugin UGC Video Ads Skills - Automations.app includes several skills that touch the content of a user-generated content (UGC) video ad. The table sets four of them side by side, following the plugin's listing. CTA stands for call to action.

| Skill | Action | What it addresses |
|---|---|---|
| `ugc-creator-script` | Plans or drafts conversational ad scripts | A supplied product brief, authentic creator voice, timed beats, evidence, a clear CTA |
| `ugc-caption-overlays` | Writes caption and text-overlay plans | Readable subtitles, accessibility, disclosure visibility, synchronized proof |
| `ugc-creative-variants` | Designs controlled ad variations | Hooks, creative angles, proof, CTA, length or format |
| `ugc-compliance-qa` | Reviews a script, storyboard, footage or edit | Truthful claims, endorsements, disclosure, user consent, policy fit, production readiness |

Three of the four skills produce something new: a script, a text plan or a set of variations. The fourth, `ugc-compliance-qa`, examines material that already exists.

Several themes recur across the rows. Disclosure appears twice, since `ugc-caption-overlays` plans for its visibility and `ugc-compliance-qa` checks for it. The CTA also appears twice: `ugc-creator-script` uses a clear one, and `ugc-creative-variants` treats it as an element to vary. Proof is synchronized in the caption plan and varied in the variants skill, while the script skill draws on evidence.

Production is a concern of two skills. `ugc-creative-variants` preserves production feasibility and experimental clarity as it designs variations, and `ugc-compliance-qa` includes production readiness in its review.